The lone `--` in a `claude mcp add` command is a divider between two parts. In the example below, the words before it are read by Claude Code: `--scope user` sets the scope, and `rooms` is the server name, which labels the MCP server's tools. The words after it, from `uvx` onward, form the command that starts the MCP server.

```bash
claude mcp add --scope user rooms -- \
  uvx --from "mcp[cli]==2.4.0" mcp run /path/to/server.py
```